No webhook announces that a Claude Managed Agents (beta) workflow run has started, paused or finished. A backend that needs to react has two routes: read the primary thread's stream, or list the session's events. Neither route shows the workflow itself or the calls with which the agent starts and manages its runs. What the client does receive is the set of `workflow_run.*` events, for example `workflow_run.created` for a new run and `workflow_run.status_ended` as its last status event.